**Q: Beyond goals, employees and hiring, are there any other BambooHR tools for Claude, say for overseas workers or dates?**

There are. The BambooHR listing in the Claude marketplace also includes these four tools:

```
get-bhr-global-worker
convert-remote-currency
get-remote-contractor-eligibility-questionnaire-schema
calculate-date
```

Their names point to a global worker, currency conversion, the schema of a contractor eligibility questionnaire, and date calculation. On the subject of overseas workers, the listing says that customers hiring through BambooHR's employer of record offering can use the connection to see global workers, outstanding onboarding steps, and which countries they can hire in.